**`estimated_overage_spend`: overage only, and an estimate**

`estimated_overage_spend` in Get Skill Usage (`GET /v1/organizations/analytics/skills`, the Claude API endpoint for Claude Enterprise organizations with a `read:analytics` key) covers overage alone. Usage that included seat allowances cover bills nothing, so it allocates $0 to this field. The number is an estimate, not a billing figure. Its method depends on the product: spend from Claude Code, Cowork and Office Agent uses request-level skill attribution, while claude.ai chat spend is approximated in proportion to skill-invoking messages.